**Analyzing moderated content in a Claude deployment**

"Analyze moderated content" is one of three best practices for running content moderation on the Claude API in production. It means keeping track of which types of content the moderation system flags. That record serves two ends: it reveals trends in what gets flagged, and it points to areas where the system could be improved. The other two practices are giving users clear feedback about flagged messages and continuously evaluating the system's performance.